Dmitri, a backend developer, picks a model from the list in Claude Code in his terminal, and his request is rejected. The model is right there in the picker, yet his teammate's picker doesn't list it at all.

His company is on the Claude Enterprise plan and has disabled that model through model access settings, which control the models and effort levels (computation per response) that members can select. Those settings apply in Claude Code with CLI version 2.1.199 or later. Members on earlier CLI versions still see disabled models and effort levels in the picker, but requests that use them are rejected.

An older CLI therefore doesn't get around the restriction; it only shows choices that fail. On version 2.1.199 or later, Dmitri's picker lists only the models he has access to.